# Troubleshooting a Python tool search loop

These checks compare your loop with the reference implementation in the Claude Cookbook recipe "Tool search with embeddings" (November 24, 2025), in which Claude finds tools by calling a `tool_search` meta-tool. The reference has this outline:

```python
for turn in range(max_turns):  # max_turns defaults to 5
    response = claude_client.messages.create(
        model="claude-sonnet-5-5",
        max_tokens=1024,
        tools=TOOL_LIBRARY + [TOOL_SEARCH_DEFINITION],
        messages=messages,
        extra_headers={"anthropic-beta": "advanced-tool-use-2025-11-20"},
    )
    messages.append({"role": "assistant", "content": response.content})
    if response.stop_reason == "end_turn":
        for block in response.content:
            if block.type == "text":
                print(block.text)
        break
    if response.stop_reason == "tool_use":
        ...  # process the calls and collect tool results
```

**The run ends with no final answer.** The answer is printed only when `stop_reason` is `"end_turn"`. Because `run_tool_search_conversation(user_message, max_turns=5)` makes five calls at most by default, a conversation whose fifth response is still `"tool_use"` leaves the loop without reaching that branch. Raise `max_turns` for tasks that need more rounds.

**Earlier turns are missing from later requests.** Look at where the assistant message is stored. The reference appends `response.content` to `messages` immediately after the call and before it examines the stop reason, so the following request contains the whole conversation, including Claude's tool calls.

**Search results don't deliver the tools.** Confirm that the request includes `anthropic-beta: advanced-tool-use-2025-11-20`. This beta header is what enables tool definitions in tool results, and the Python SDK accepts it through the `extra_headers` argument.

**Tool calls go unanswered.** Verify that the code separates the two stop reasons. `"end_turn"` means print the text and stop, whereas `"tool_use"` means process the calls and gather their results. For any other value, the reference prints "Unexpected stop reason" and exits the loop.